**Doesn't the Slack plugin's channel summary leave names out and just give you paragraphs about what was discussed?**

Neither part matches what the command asks for. The `summarize-channel` command in the partner-built Slack plugin, found in Anthropic's anthropics/knowledge-work-plugins repository, tells Claude to keep the summary scannable by using short bullet points grouped by topic. On names, its instruction is: "Mention who said what when it's relevant (e.g., decisions, action items)." Attribution is therefore conditional on relevance. Decisions and action items are the two examples given of points where the speaker should be named, and the command does not require a name on every bullet.